Replace or mutate: that is the difference a developer meets when moving tool-result caching from PHP to Ruby with the Claude SDK's beta tool runner. PHP code runs the tool itself, builds each `tool_result` with `cache_control` included, and substitutes it for the runner's automatic append by calling `pushMessages()`. Ruby code leaves the appending to the runner and afterward adds `cache_control` to the existing blocks, before the next request, by editing the last entry of `runner.params[:messages]`.